**Core actions of Claude Code's `Confirmation` context**

The `Confirmation` context in Claude Code's `~/.claude/keybindings.json` covers permission and confirmation dialogs. Its `confirm:yes` action confirms and defaults to Enter, and `confirm:no` declines and defaults to Escape. For moving through a dialog's choices, `confirm:previous` (Up) goes to the previous option and `confirm:next` (Down) goes to the next. `confirm:toggle`, bound to Space, toggles a selection.